A bookmarked Claude Console link keeps showing a developer the wrong workspaces. She builds a timetable assistant for a rail operator on Google Cloud, and none of her project's workspaces appear.

Claude Console links open in whichever Anthropic organization the browser is signed in to. For Claude Models on Google Cloud (Anthropic managed), including setup of Enterprise Frontier Safeguards (in beta), she should enter through Google Cloud before following any such link:

1. Go to Claude Platform in the Google Cloud console (console.cloud.google.com/agent-platform/claude-platform).
2. Select the project.
3. Select **Anthropic managed** and click **Open Claude Console**.

To confirm where she landed, she opens **Settings** > **Organization**. The **Google Cloud project number** row must show her project's number, not its ID. If that row is missing, she is probably in another organization.